**Searching preprints from Claude Code**

Working with bioRxiv and medRxiv preprints inside Claude Code takes four steps. Add the life sciences plugin marketplace first:

```
/plugin marketplace add anthropics/life-sciences
```

Next, install the plugin:

```
/plugin install biorxiv@life-sciences
```

The third step is a restart of Claude Code, and the fourth is running `/mcp` to confirm that the server is connected. The plugin installed this way, `biorxiv@life-sciences`, is the bioRxiv integration.